A newly hired general counsel wants a Claude assistant to learn how her department works before it does anything else. A month later she expects to start an acquisition and will need to give it the particulars of that transaction too.

Both needs fall to cold-start-interview, a component of the Corporate Legal plugin in the Claude marketplace. As the listing describes it, the component runs a house cold-start interview, an initial setup conversation that draws on a request list and a prior memo. With the `--new-deal` flag, it gathers deal-specific context instead. The interview is modular: it identifies which practice areas apply, such as M&A (mergers and acquisitions), Board & Secretary, Public Company and Entity Management. She would run the house interview for the department now and use `--new-deal` when the acquisition begins.